**Starting Claude Cowork tasks from any device**

Web, desktop and mobile can all be used to start and check on tasks, because Claude Cowork is now able to run in the cloud. Anthropic stated this in an update on December 11, 2026. That update also announced the end of the earlier phone-to-computer handoff feature in Claude Cowork, which was called Dispatch.